**What pinning `audience` adds to an Okta rule**

`audience` makes an Anthropic federation rule check whom an Okta token was issued for. Its value should equal the audience configured on the Okta custom authorization server, which for the Claude API is `https://api.anthropic.com`. With the field in place, Anthropic rejects tokens issued for a different audience during the Workload Identity Federation exchange, the step that trades an Okta JWT for a short-lived Anthropic access token.

```json
"match": {
  "subject_prefix": "0oa1b2c3d4e5f6g7h8i9",
  "audience": "https://api.anthropic.com"
}
```